Trial records are typically kept for 15-25 years, with the sponsor specifying the exact period, according to Anthropic's clinical-trial-protocol skill. The regulatory figures it cites are each 2 years, counted from different events. Drug studies (21 CFR 312.62) count from approval of the marketing application or from closure of the IND, the Investigational New Drug application. Device studies (21 CFR 812.140) count from when the investigation is terminated or concluded. ICH-GCP sets a minimum counted from the last approval of a marketing application, longer where local regulations say so. The skill is in the GitHub repository anthropics/healthcare.